A marketing lead at a furniture maker drafts style instructions for Claude full of phrases like "warm and modern", then wonders what a better file would contain. Anthropic's article "How to create Skills" (November 19, 2025) points to its `brand-guidelines` skill, a SKILL.md file of custom instructions for applying Anthropic's brand, and explains why it considers that example strong.

The first reason is that it provides precise, actionable information that, in the article's words, "Claude doesn't inherently have": exact hex codes such as `#d97757`, font names such as Poppins and Lora, and size thresholds such as 24pt and larger for headings. The second is a clear description that tells Claude both what the skill does and when to trigger it. The marketing lead can follow the pattern by recording her company's own codes, fonts and sizes.